# How to turn a repeated Claude prompt into a Skill

These steps follow the advice in Anthropic's March 5, 2026 guide "Skills explained," using code security review as the task.

**1. Begin with a prompt.** A prompt is the natural-language instruction you give Claude during a conversation. It is your primary way of working with Claude, and it is ephemeral, conversational and reactive.

**2. Spell out what you want.** The guide's sample security-review prompt names the vulnerability types to check, among them injection flaws, authentication and authorization issues, broken access control and cryptographic failures. For every issue it requests a severity level (Critical/High/Medium/Low), the location in the code, an explanation of the risk, a specific fix and best practice guidance. A placeholder holds the code context. The prompt also asks about OWASP Top 10 vulnerabilities and dependencies with known vulnerabilities, and it ends: "Please prioritize findings by severity and potential impact."

**3. Watch for repetition.** Prompts do not persist across conversations. If you keep typing "review this code for security vulnerabilities using OWASP standards" in one conversation after another, Anthropic says it is time to create a Skill.

**4. Check the fit.** A Skill is a folder of instructions, scripts and resources that Claude loads when relevant. Anthropic recommends Skills for specialized tasks that must be done consistently and efficiently: organizational workflows such as compliance procedures or document templates, domain expertise such as PDF manipulation or data analysis, and personal preferences such as coding patterns or research methods.

**5. Capture the instructions.** Moving the procedure into a Skill saves re-explaining it and, in Anthropic's account, keeps execution consistent. The guide names project instructions as another place to capture repeated workflows or specialized knowledge.